A `prompts/list` or `prompts/get` request copied directly from the Model Context Protocol (MCP) specification's short examples is incomplete, because those examples omit request metadata to save space. In version 2026-07-28, that metadata covers the protocol version (`io.modelcontextprotocol/protocolVersion`), client information (`io.modelcontextprotocol/clientInfo`) and client capabilities (`io.modelcontextprotocol/clientCapabilities`). It travels in `_meta`, and each request a client sends MUST carry the required `_meta` fields.